**The Auto mode server row in `/status`**

The **Auto mode server** row in Claude Code's `/status` output confirms that Amazon Bedrock is checking Claude's actions before they run in auto mode, for the main conversation. On a direct connection with Claude Code v2.1.319 or later, send a prompt in auto mode on a supported model, wait for the reply, then run `/status`. A value of `Enabled` means the checks are running. Connections through a gateway or proxy follow a different debugging procedure.